**The `reused_existing` status**

`reused_existing` is a row status available from version 4 of the variant manifest contract in the claude-for-manufacturing plugin. It means that a variant document with the same name and parameter values already existed and was measured rather than created again. The `trade-study-report` skill scores such a row just as it scores a `generated` row. The row's `document_ref` is the existing document, and the skill says that the variant was reused.

```yaml
status: reused_existing
```